Tomás added an `<iframe>` that points at his logistics dashboard to the UI of his MCP App in Claude. He assumed that the tag alone would be enough, but the dashboard doesn't appear.

What he is building is an embedded site, a website that an MCP App loads inside its view (one rendered instance of the app's UI in Claude). Three things have to be in place:

1. Tomás declares the dashboard's origin in `frameDomains` on his remote MCP server.
2. He sets the `frame-ancestors` header on the dashboard site.
3. Claude allows that origin for his connector.

His declaration doesn't settle the third point. With a Verified listing in the Connectors Directory, the listing must allow the origin. With a custom connector added by URL, the user must allow it in a conversation, an option available to a limited set of organizations and not in every conversation.